A bicycle repair shop owner named Tomasz once tried a reply tool that gave him stiff letters he never sent. He threw each one away and typed his own. Now he wonders why the ticket-deflector skill in Anthropic's small-business plugin would be any different.

The skill's gotchas file treats this as a known failure. It says the value of ticket-deflector is that customer replies sound as if the owner wrote them, and that a bland corporate draft gets rewritten from scratch, which is wasted effort. Its bad example reads:

> Dear Customer,
>
> Thank you for reaching out. We apologize for any inconvenience and are committed to resolving your issue in a timely manner. Please allow 3–5 business days for processing.
>
> Sincerely, Customer Support

To avoid such drafts, the skill has Claude read the owner's voice profile, a shared file named `voice-profile.md`, before writing.